A first pull request from someone with no engineering role reached production the day after it was opened at Mid-Ohio Food Collective, Ohio's largest food bank. As Anthropic's case study tells it, the author worked in technical support and received her first assignment over a phone call. Director of Software Engineering Mark Mollenkopf found the pull request in Slack once he arrived home, and said of her new ability to build, "That's why she wanted to be on our team." The tool she had been set up with was Claude Tag, which the Food Collective's team briefs through Slack.